# Questions about `$.ui.place` in Claude Code mods

`$.ui.place`, available in Claude Code v2.1.314 or later, lets a mod (a plugin that runs code on Claude Code events) add a row, meaning a line in the terminal transcript after the latest message.

**How does the mod know that the row was drawn?**
It reads the result. A drawn row gives `{ isPlaced: true, requestId }`. Otherwise `isPlaced` is `false` and `reason` holds the explanation, for example `no attached surface draws placed rows yet`.

**Can a mod place any number of rows?**
No. There is a limit on the rows a mod can have at one time, and that limit is one of the reasons `isPlaced` comes back `false`.

**Why did a repeat call add nothing?**
While a row with that `id` is still in the transcript, a second call with the same `id` creates no new row and resolves with the `requestId` of the existing one:

```javascript
await $.ui.place({ id: 'build-status' }) // adds the row
await $.ui.place({ id: 'build-status' }) // no new row, same requestId
```

Changing what the row shows is done by redrawing the row.

**Why did the row disappear?**
Either the conversation ended, the user rewound to a point before the row, or the conversation was compacted in a session that wasn't using fullscreen rendering.

**Does `--resume` restore rows?**
It doesn't. A mod that wants the row back has to call `$.ui.place` once more.